An office manager at a small recruiting agency, Helen, got several messages in one afternoon: colleagues were seeing "You've reached your team's shared daily usage limit" in Claude and asking whether they were finished for the day.

On a Claude Team plan with a shared limit, which caps the whole team's total usage apart from each member's own limits, the outcome depends on usage credits, Claude's pay-as-you-go way of continuing past plan limits. If usage credits are turned on, members carry on using them after the shared limit is reached. If they are off, members have to wait until the limit resets.

The same two outcomes apply to "You've reached your team's shared weekly usage limit." Before answering her colleagues, then, Helen needs to establish one thing: whether usage credits are on.